**Timeline: how Zingage filled a morning shift overnight**

Zingage is a Claude-powered AI agent platform that coordinates care for home care agencies. Anthropic's case study on the company gives this real example from a private pay agency.

**1:45 AM.** A caregiver called to say she couldn't make her morning shift. Zingage's voice agent answered, recognized her, confirmed which shift was affected, and passed the details to Zingage's coordination system.

**Within minutes.** Zingage queried the agency's electronic medical record (EMR), identified the patient's care requirements, and began outreach. It texted 23 caregivers and placed AI-powered phone calls to qualified replacements.

**By 3:36 AM.** A replacement had been confirmed and assigned in the EMR, and shift notes had been posted.

**On arrival.** The agency's team found the problem already solved.

The lookup, the assignment, and the notes all took place in the EMR because that is where Zingage operates. It reads caregiver profiles, writes shift notes, updates schedules, and posts visit documentation directly in the systems agencies already use. Since each action is native to the EMR, the agency's existing workflows and audit systems see it immediately, and there is no synchronization layer that could introduce errors or delays.

On the phone side, Zingage handles multilingual calls natively and detects the language directly from the caller's speech. At the time of the case study, English and Spanish were fully live and additional languages were in development.